A translation agency runs an agent on its own server to tidy subtitle files. The developer wants to try `claude-haiku-5-5` in place of `claude-opus-5-5` and has been searching the environment's settings for a model field. She also wonders whether running tools on her own machine narrows the list of models.

It doesn't. Self-hosted sandboxes, the beta Claude Managed Agents feature that executes tool calls on infrastructure you control, work with every Claude model available in Managed Agents. Both `claude-haiku-5-5` and `claude-opus-5-5` are supported.

Her search failed because the model is configured on the agent, and the environment is the wrong place to look. A `self_hosted` environment is a work queue that her worker process serves. To try the other model, she sets it in the agent's configuration, and sessions keep targeting the same environment.